**Q: We run plates, so each reading has a well like A1 or B3. My understanding is that the instrument-data-to-allotrope skill treats the well position as sample information in ASM. Is that so?**

It does. The Field Classification Guide in the instrument-data-to-allotrope skill of Anthropic's bio-research plugin maps well position to `location-identifier` inside the Allotrope Simple Model (ASM) `sample-document`. The rule is that a value identifying or describing what was measured (not how) goes in that document.

The other fields there are `sample-identifier` for the sample ID ("LIMS-001234"), `written-name` for the sample name ("CHO Cell Culture Day 5"), `batch-identifier` ("Batch-2024-001") and `description` ("Protein expression sample"). A sample's type or role goes in `sample-role-type`, with values such as "unknown sample role" or "control sample role".